**The two storage settings to update in the Claude Console**

**Sealed Safety Data storage** is the Claude Console workspace setting where you pick the new bucket when you change the customer-owned Amazon S3 bucket for Enterprise Frontier Safeguards (EFS, in beta). Do this in every workspace that uses the old bucket. A second setting, **Safety Case and Transcript storage**, may also use the old bucket in a given workspace. Where it does, select the new bucket there as well. Save after making the selections.